**Did the 1M token context window for Claude Sonnet 4 ship on every cloud on day one?**

No, it arrived in two steps, two weeks apart. Beta support for a 1M token context window in Claude Sonnet 4 launched on August 12, 2025 on two platforms: the Claude API and Amazon Bedrock. Vertex AI was not in that first group. The 1M token context window became available on Vertex AI on August 26, 2025. A team on Bedrock could therefore try the million-token window in beta from August 12, while a team on Vertex AI had to wait until August 26.